**From credential to sender type on Claude Platform**

Knowing how a flagged message was authenticated tells you which sender record the beta Safety Cases API returns on Claude Platform. A workspace key produces an `api_actor` holding `api_key_id`. A service account shows up as a `service_account_actor` holding `service_account_id`. Personal keys and user sign-ins both lead to a `user_actor` with `user_id` and `email_address`; the email may be `null`, and always is in organizations lacking a parent organization. The record appears in the message read's `actor` field.